Mei publishes a set of writing plugins for Claude Code from her own GitHub repository. To make the catalog easy to recognize, she named it `claudeai-writing`. Her first tester runs `claude plugin marketplace add` and gets this refusal:

```text
Cannot add marketplace "claudeai-writing": names starting with "claudeai-" are reserved for marketplaces hosted on claude.ai
```

The prefix is the problem. In Claude Code, plugin marketplace names that start with `claudeai-` are reserved for marketplaces hosted on claude.ai, and `claude plugin marketplace add` refuses any other marketplace that uses one. Mei's catalog is hosted on GitHub, so it doesn't qualify.

She changes the `name` key in `marketplace.json`, the file that defines her marketplace, to `mei-writing-kit`, and asks the tester to add it again.